`GET /v1/compliance/apps/sessions/local/{session_id}/messages`, the Claude Platform Compliance API endpoint for the messages of a session run on a user's machine, binds every `page` cursor to two things: the session it was issued for and the `order` (sort order) it was issued for. A cursor reused with another session or another sort order returns a 400 `invalid_request_error`:

```text
The page parameter is not a valid cursor for this request.
```